**Omitted results and refused URLs under `limited` networking**

One restriction produces two symptoms in Claude Managed Agents (beta header `managed-agents-2026-04-01`). Consider a cloud environment with `limited` networking whose `allowed_hosts` does not match `arxiv.org`. When the agent runs `web_search`, results from that host are left out of what comes back. When it calls `web_fetch` on a URL there, the outcome is explicit: the agent receives an error result, and that error is named `url_not_allowed`.